A freelance developer named Tomasz built a travel-planning chatbot in Node.js and wrote his own loop for handling Claude's tool calls. He wants to replace that loop, attach his own HTTP headers to its requests, and cancel a run when a visitor closes the chat.

The toolRunner helpers in the Anthropic TypeScript SDK (anthropic-sdk-typescript) fit this job, and his three needs map to three releases:

- Version 0.63.0 (2025-09-17) added the toolRunner helpers.
- Version 0.64.0 (2025-09-26) let toolRunner take custom headers.
- Version 0.84.0 (2026-04-07) added AbortSignal support for the tool runner. AbortSignal is JavaScript's standard object for cancelling work in progress.

Since cancellation came last, Tomasz needs 0.84.0 or later to get everything. A project pinned to 0.64.0 has the helpers and custom headers but predates AbortSignal support.